**Q: Isn't `response.content` just the answer string? I'm calling Claude's Messages API from Python and want plain text that I can print.**

`response.content` holds content blocks, and each block has a `type`. To get plain text with Anthropic's Python SDK, keep only the blocks whose type is `"text"` and join their `text` values into one string:

```python
from anthropic import Anthropic

client = Anthropic()
messages = [{"role": "user", "content": [{"type": "text", "text": "Say hello."}]}]

response = client.messages.create(
    model="claude-sonnet-5-5", max_tokens=8192, messages=messages
)
text = "".join(block.text for block in response.content if block.type == "text")
print(text)
```

The condition `block.type == "text"` skips any block of another type. If you make many calls, such as looping over several questions about one PDF, wrap these lines in a small helper function.